**Saved memories only help if Claude sees the exact same code again, right?**

No, a stored pattern can carry over to similar code. The Claude Cookbook tutorial "Memory & context management with Claude Sonnet 4.6" (May 22, 2025) shows this with Claude's memory tool, which saves notes as files under `/memories`. In the first conversation, Claude reviewed a thread-based Python web scraper and stored a pattern about shared mutable state, meaning data that several concurrent workers modify. A new conversation then asked it to review a different program, the asyncio API client in `memory_demo/sample_code/api_client_v1.py`. After reading its notes, Claude flagged `self.responses` and `self.error_count` as shared mutable state accessed from multiple coroutines. The second program used coroutines instead of threads, and Claude applied the same concurrency pattern to it.